**Why a trace can show `adaptive` when the request said `enabled`**

A developer calls the Claude API at `POST /v1/chat/completions` with thinking set to `enabled`, then sees `anthropic.thinking.type` equal to `adaptive` in the OpenTelemetry trace. This happens when the OpenAI-compatible endpoint converts that setting to adaptive thinking while turning the call into a Messages API request. Field-based attributes record the Messages API side of that translation, so they may not match what went over the wire in the application's call. The rule covers the `anthropic.chat.completions.create` span, except for the attributes specific to it, such as `gen_ai.response.finish_reasons`.